Five features of a Word (.docx) file require Claude to open the document up and read its underlying XML: comments, complex formatting, document structure, embedded media and metadata. The first step is to unpack the file into a directory with this command:

```bash
python ooxml/scripts/unpack.py <office_file> <output_directory>
```

The docx skill, presented as an example in Anthropic's guide "How to create Skills," gives these instructions under the name raw XML access.